Claude Team plan prices and plans are subject to change at Anthropic's discretion. Figures quoted in billing examples, such as $25 per Standard seat on a monthly plan for US customers before tax, reflect monthly prices that can be revised. Current pricing for a given location is displayed at claude.ai/upgrade.